**Following a chat's lifecycle through Claude Enterprise audit logs**

Creation, renaming and deletion of a chat with Claude each produce an audit log entry in Enterprise organizations. The entries identify the chat by its unique identifier, since exports leave out chat titles and content; Primary Owners can get chat inputs and outputs through data exports. The entity type on these entries is `chat_conversation`. The event names, each with a date added of 2024-09-04, are `conversation_created`, `conversation_renamed` and `conversation_deleted`.